**Q: I approved the managed settings in my own terminal, but my job still fails with "managed settings need your approval." The job runs under a different user with `CLAUDE_CONFIG_DIR` set. Isn't approval machine-wide?**

It's tied to a directory. Claude Code keeps the approval and the approved server-managed settings in your configuration directory, so both runs have to use the same one.

The normal fix for this message is to run `claude` in a terminal, approve the settings if the security approval dialog appears, and rerun the command that stopped. Because your job ran as another user and with `CLAUDE_CONFIG_DIR` set, run `claude` the same way, as that user and with the same variable value. Either condition alone calls for this matching step.